An incident coordinator at a travel company realizes that her whole response plan lives in one chat tool. If that tool fails during an outage, nobody knows where to meet. Anthropic's On-Call Kit, which runs Claude in a team's incident channel, reserves a line for this in its `ONCALL.md` policy template: the out-of-band path for when Slack itself is down.

The line is a human-owned note saying where the team coordinates when Slack is unavailable. The template's example is the pager's own incident notes plus a video-call bridge. It is plain about the limit: "Claude can't help here." The line exists so the team decides before an outage, not during one. The coordinator fills it in with her team during the setup Interview, when the template's placeholders get their values.